A user customizing a plugin is meant to receive the MCP results as one collected set in the closing summary, not as a series of separate messages while the search is under way. Claude is instructed to work through each identified tool, gather what it finds, and hold the results until that summary. The instruction belongs to Phase 4 (Search for Useful MCPs) of cowork-plugin-customizer, a skill in Anthropic's knowledge-work-plugins repository.